How many pods should the new copy get? A platform engineer at a solar-panel installer asks this while preparing a second Kubernetes deployment with different certificates for the link between Claude and the company's job-quoting server. Her plan is to reuse the old pod count so that the two deployments match.

She needs to add up the whole tunnel first. In Claude Enterprise, all installs of one MCP tunnel must total at most three tunnel clients, or one can be refused. Both pods and hosts count as tunnel clients, so any added Docker Compose host is part of the sum.

On Helm, the value that she controls is `gateway.replicaCount`. When she adds the second install to change the certificate option, she counts the clients that already run and chooses the second install's `gateway.replicaCount` so that the total stays within three.